**Getting a written plan before files change**

Before Claude Code starts modifying code across multiple packages, a developer can have the approach worked out and saved as a file. For instance, someone about to update a type in `packages/shared/` and its callers in `packages/api/` would ask for the plan first and move on to edits afterwards. The feature for this step is plan mode, in which Claude puts the plan into a plan file. Starting there helps the multi-package change stay consistent.